Only when needed, and only as an option: those are the terms under which one Claude marketplace plugin for Cafe24 (카페24) shopping malls says it points users to Poptin (팝틴). This commitment comes from the plugin's own listing, which otherwise describes 10 Korean-language skills for improving a mall's sales and conversion rate. The plugin is made by Automations.app and is listed as "카페24 매출·전환율 개선 스킬 - Automations.app."